**Keeping the last message of a Claude tool loop in Java**

To end up with only Claude's concluding message in Java, overwrite one variable on every pass of a loop and read it afterward. This pattern is needed because the Anthropic Java SDK lacks an `until_done()` equivalent on its beta tool runner class, `BetaToolRunner`. In the example, `client` is an `AnthropicClient` and `calculateSum` is a `BetaRunnableTool` defined earlier.

```java
BetaToolRunner runner = client.beta()
    .messages()
    .toolRunner(MessageCreateParams.builder()
        .model(Model.CLAUDE_OPUS_5_6)
        .maxTokens(1024)
        .addUserMessage("What's 15 + 27?")
        .addTool(calculateSum)
        .build());

BetaMessage finalMessage = null;
for (BetaMessage message : runner) {
    finalMessage = message;
}
```